Stale UI state in a Zoom UI Toolkit app is avoided by calling `closeSession`/`destroy` when the toolkit is torn down. A second check belongs beside it: making sure the toolkit's CSS has been loaded. Together these form the step named "Confirm CSS and Lifecycle" in the UI Toolkit 5-Minute Preflight Runbook, the checklist that the partner-built Zoom plugin provides in the anthropics/knowledge-work-plugins repository.